**Q: Our company has its own in-house HTTP stack and I don't want OkHttp on the classpath at all. Can the Anthropic Java SDK run on top of ours?**

Yes. The Anthropic Java SDK keeps its core logic in the `anthropic-java-core` artifact, which does not depend on OkHttp and works with any HTTP client. Plugging in a completely custom client takes three steps:

1. Swap your `anthropic-java` dependency for `anthropic-java-core`.
2. Write a class that implements the SDK's `HttpClient` interface on top of your stack.
3. Construct `AnthropicClientImpl` (synchronous) or `AnthropicClientAsyncImpl` (asynchronous) using that new class.

The dependency swap matters because `anthropic-java` depends on both the core artifact and `anthropic-java-client-okhttp`, and the latter is what brings in OkHttp.